**What the SDK beta namespace does automatically**

The beta namespace of the Claude SDKs (`client.beta`, written `client.Beta` in C# and Go, `client.beta()` in Java and Rust, and `$client->beta` in PHP) picks the correct endpoint-specific beta header for each call and attaches it. An endpoint-specific header is an `anthropic-beta` value that a beta API requires on every request, as the agents, sessions, environments, tunnels and memory store endpoints do. Adding these values manually is needed only for raw HTTP requests.